# The economics of `"drop_block"`

On the Claude API, a replayed `thinking` block must pass a prefix check: the conversation before it has to be unchanged. Under the `thinking-binding-controls-2026-08-01` beta, setting `thinking.block_binding.prefix_mismatch_behavior` to `"drop_block"` makes the API drop a failing block so that the request succeeds. The success is paid for in other ways.

**Caching.** Dropping invalidates the prompt cache from the first dropped block onward.

**Output tokens.** Claude can spend more output tokens working out reasoning it can no longer read. If something in the history changes on every turn, that expense can recur on every turn.

**Quality and latency.** Both can be affected. Run evals on your own workload before relying on the setting.

These costs determine where the setting belongs. It is appropriate for measuring breakage, as a recorded stopgap while a change to the history is being fixed, and for a planned drop. It is inappropriate as a permanent cover for a change your code keeps making, since the edit remains.

Client-side compaction is the standard case of a planned drop. Keep-tail and background compaction have no append-only client-side form without the `compact-2026-09-04` beta (on-demand compaction), yet preserved thinking does not require a rewrite of them. A team measures the scheme its product already has, chooses `error` or `drop_block`, and records the decision. When your own code writes the summary, two options are documented: remove the thinking from the turns you keep, or send `drop_block`.

While the setting is on, the damage should stay visible. For each session, count the responses whose `input_transformations` field has a `prefix_binding_mismatch` entry, and fix the edit behind them.